**I'm filling in a table of Claude API features. What goes in the zero data retention column for progress updates, a plain "yes"?**

Write "Eligible," and add a caveat. Progress updates, the short notes that Claude writes between tool calls, are eligible for zero data retention (ZDR), but restrictions apply to Covered Models. A bare "yes" would drop that condition, so check whether the model you use is a Covered Model and what the restrictions are.

If your table has an endpoint column, the eligibility applies to `/v1/messages` requests with `thinking`. For the status column, the feature is in beta on select models such as Claude Opus 5.5: you set `thinking.display` to `"updates"` on the Messages API and send the `thinking-display-updates-2026-08-18` beta header.